Lucía maintains a React dashboard for a customer support team. She wants a video call to start when her component appears and to close when the agent navigates away.

The Zoom plugin's reference in Anthropic's knowledge-work-plugins repository shows a React pattern for the Zoom Video SDK UI Toolkit, Zoom's pre-built video chat interface. A `useRef` points at the container div. Inside `useEffect`, `joinSession` starts the call, and the effect's cleanup function calls `closeSession`. The dependency array is `[jwt, sessionName, userName]`.

```jsx
function VideoSession({ jwt, sessionName, userName }) {
  const containerRef = useRef(null);

  useEffect(() => {
    const config = {
      videoSDKJWT: jwt,
      sessionName,
      userName,
      sessionPasscode: "abc123",
      featuresOptions: { video: true, audio: true, leave: true },
    };

    if (containerRef.current) {
      uitoolkit.joinSession(containerRef.current, config);
    }

    return () => {
      if (containerRef.current) {
        uitoolkit.closeSession(containerRef.current);
      }
    };
  }, [jwt, sessionName, userName]);

  return <div ref={containerRef} style={{ height: '600px' }} />;
}
```

Both calls are guarded by a check on `containerRef.current`.